**What should the "still running" message for an async tool call say?**

Include two things in the `content` of a running result, the first answer you give to an async call in the Claude API on a supporting model. State that the work is still going, and identify it, for instance with a job ID:

```json
{
  "type": "tool_result",
  "tool_use_id": "toolu_01",
  "content": "Started job 12. The tests are still running.",
  "status": "running"
}
```

Claude needs the ID whenever another of your tools takes one, such as a tool that cancels work. If multiple calls are running together, mention the ID again in every late result (the output you send afterward), which can help Claude match output to the right call.